A catering company has an overdue bill for a wedding that exists only in its accounting ledger. The owner has Airwallex connected and would like the reminder to include something the client can click to pay.

The invoice-chase skill in Anthropic's Small Business plugin allows this at the owner's request. For a ledger-only invoice, one that has no Airwallex invoice behind it, the owner can ask for an Airwallex pay link. The link comes from `create_payment_link`, called with `title`, `amount` and `currency`, and with `reference` and `metadata` set to the ledger invoice number. No `shopper_email` is passed.

The skill also fixes when the link is made. It is created inside the batch approval, the step where the owner approves a batch of reminders, and never on its own.